# Who to Target and How Many: Profile and List Size in the lead-finder Skill

The lead-finder skill is part of Anthropic's Small Business plugin, kept in the GitHub repository anthropics/knowledge-work-plugins. It builds prospect lists for small business owners. Its reference file `gotchas.md` catalogs failure modes that produce a list nobody calls or, worse, one that damages the owner. Two of these concern the shape of the list: whom it targets and how long it runs.

**The profile comes from data.** An ideal-customer profile describes the kind of buyer worth seeking. The skill warns against asking the owner to supply one, reasoning that owners describe who they wish they sold to, while the data describes who actually pays. The gap between the two is usually the whole insight. An answer such as "Mid-size commercial clients, really anyone who values quality" also gives a search no usable filters.

The skill therefore tells Claude to derive the profile from customer records and then check it with the owner. In its example, Claude reads 340 customers from QuickBooks, ranks them by value and compares quartiles. It reports that the best customers are commercial property managers with 3 to 15 buildings inside 25 miles who came by referral, and asks whether that matches. The owner's role is to correct the profile, not to invent it.

**The list stays short.** Scraping every company in a category within 50 miles and delivering 512 rows hands the qualification work back to the owner, who was trying to hand it off. The owner cannot tell where to start and never reopens the file. The skill's target is forty to sixty rows, each carrying a reason to call, sorted by score, with an account of what was cut and why:

```
47 companies met the bar; 61 more were found and cut for weak fit.
```